**Locked by Anthropic** is a label on the Claude for Government Config page. It means that Anthropic applied the lock at the application level, and that the administrator's own tenant did not. The label appears on features that are not available in Claude for Government. Only Anthropic can change or unlock the settings that carry it.